Devon, an IT director at a sporting goods retailer, has scored his company at 24 on an AI readiness check. Some systems are modern and others are not, and he wants to know how many projects to start and in which departments.

His score comes from the readiness matrix in Anthropic's Enterprise AI Transformation Guide for Retail, where eight dimensions are each rated from 1 to 6. The scoring guide places 16-31 points in Moderate Readiness, the middle band.

At that level, the guide recommends beginning with 2-3 strategic pilots in content generation or customer service while modernizing data infrastructure. Devon's plan therefore has two tracks running together: a small set of pilots in those areas, and the data work alongside them. Parallel pilots across customer experience, merchandising and operations are the guide's recommendation for 32-48 points.